# Troubleshooting: Claude ignores my presentation guidelines outside my Project

**Symptom.** You uploaded brand guidelines and a slide outline to a Project in Claude. In a regular chat, or in another Project, you ask for a quarterly business review (QBR) and the deck does not follow them.

**Cause.** Projects are bounded. A Project is a single workspace for uploaded documents and conversation history, and context placed in it exists only there. That design serves work whose context accumulates, such as a multi-week campaign, an evolving product launch or research that builds on prior results. It does not make guidelines apply automatically wherever you need them.

**Fix.** Move the guidelines and structure into a skill, which is a packaged approach that Claude loads when a task matches. After creation, a skill is available in every conversation, whether that is a regular chat or a chat inside a Project, and it activates automatically when you reference it.

**Check.** Ask for the review again. Naming a task related to the skill's name or purpose is sufficient for Claude to recognize it. With a QBR skill, "Reading QBR skill" appears in Claude's thinking, and the resulting deck uses your branding and preferred structure.

**If skills do not run.** They need Code execution and file creation enabled. On Free, Pro, Max and Ultra plans, look in Settings > Capabilities. On Team and Enterprise plans, an organization Owner controls that setting and Skills in Organization settings > Plugins & skills, on the Policy tab.

**Should the Project be kept?** Yes, if the work still needs accumulated context. Repeatable procedures go in skills, growing context goes in Projects, and the two can be combined when both are useful.